The redlining workflow in the docx skill, an example Skill from Anthropic's November 19, 2025 article on creating Skills for Claude, applies tracked changes to a Word document in six steps:

1. Get a markdown representation of the document.
2. Identify and group changes.
3. Read the documentation and unpack the file.
4. Implement changes in batches.
5. Pack the document.
6. Do a final verification.